The n8n plugin for Claude, which lets users talk to their n8n instance from Claude, has four tools for creating, validating and testing workflows. `create_workflow_from_code` creates a workflow from code, and `validate_workflow` validates a workflow. On the testing side, `prepare_test_pin_data` prepares test pin data and `test_workflow` tests a workflow.

```
create_workflow_from_code
validate_workflow
prepare_test_pin_data
test_workflow
```